**Which advisor fits any executor?**

A team may run several executor models with the beta advisor tool and want one advising model that all of them accept, without migrating the executors themselves. One ID meets that need, with a caveat: its advice comes back in encrypted form, so code that displays, stores or parses the advice text is affected and should be reviewed against the tool's result variants. The model is Claude Fable 5.2, selected by putting `claude-fable-5-2` in the advisor's `model`.